# How to prepare a plugin's README, license and images for the Claude plugin directory

The Claude plugin directory uses a plugin's README as the description on its listing, and it won't list a plugin that has no license. The **Validate** button in the developer portal at claude.ai/directory/manage checks both. Work inside the plugin folder, which is the folder that contains `.claude-plugin/plugin.json`.

1. **Write the README.** Place it in the plugin folder and preferably call it `README.md`. It needs at least 40 words, and text inside code blocks is left out of the count, so a file made mostly of command examples can fall short. Validation blocks with **README missing** when there is no README and **README too short** when the count is too low.

2. **Declare a license.** Either route satisfies the check: a `LICENSE` file in the plugin folder, or a `license` value in `plugin.json`. With neither, **License missing** blocks the submission.

3. **Pick accepted image formats.** Complete PNG, JPEG, GIF and WebP images are accepted, and SVG counts as a text file. Text files and font files are accepted too. Every other binary, an `.ico` icon or a `.pdf` guide for example, holds the plugin for a reviewer under **Files or downloads the validator couldn’t inspect**.

4. **Show images with Markdown image syntax.** This line displays a bundled screenshot in the README:

```markdown
![The plugin in use](images/screenshot.png)
```

Inside the README, don't put the path of a bundled image or font in backticks or in a code block, and don't refer to those files from commands, hooks or scripts. Either one holds the plugin for a reviewer.